**The tracked branch or tag of a Claude directory plugin**

Each plugin listed in the Claude directory has a branch or tag that the directory tracks, and pushing to it is how the developer ships an update. After a push, the directory picks up the new commit and puts it through the validation and security scan that the first submission went through. The result then appears as a new version on the plugin's page in the developer portal at claude.ai/directory/manage.